A data engineer named Marcus let Claude Code draft project notes for his team's weather-data pipeline, and the draft came back longer than he wanted. He is tempted to commit it untouched, since deleting anything feels risky and he has no rule for what stays.

The draft is the starting CLAUDE.md that Claude generates when `/init` is run in a repo, and it is meant to be cut down. The test for each line is whether a new joiner would need it on day one. Three things are kept: the build, test and lint commands, the conventions that matter, and the things Claude keeps getting wrong. Marcus keeps the command that runs the pipeline tests and the team's rule for naming tables, then removes the rest. Claude reads the whole file at the start of a session, so the target is under a page.